Two edits are needed to ship an agent change when an application built on Claude Managed Agents (beta) asks for a fixed agent version. The first edit is to the agent itself and yields a new version under its existing ID. The second is to the application, which must now name that new version. Skipping the second leaves every session the application creates on the old configuration. Only sessions that pin no version pick up the result of `agents.update()` on their own.